**A stale memory read between two self-hosted sessions**

Suppose session A saves a note to a shared memory store and session B, already running, reads the same file a moment later and finds the old content. In a self-hosted Claude Managed Agents environment this is expected. A's worker has to upload the change, and B's worker then has to sync it to disk. The delay is typically well under a minute, whereas cloud sessions would show the note almost immediately. The cause is the interval-based sync that `EnvironmentWorker` uses for memory stores.